**Q: I keep pasting the same long explanation of our team's process into every Claude chat. A colleague said I should "make it a skill." Isn't that just a saved prompt?**

A skill is more than a saved prompt. It is a folder of instructions, scripts, and resources, and Claude loads it when a task calls for it. The point is to package a workflow so that Claude runs it the same way every time. Once your team's conventions live in a skill, Claude already knows them, and nobody has to explain them again in each conversation. In a Claude Enterprise organization, two things must be on in Organization settings before members can use a skill at all: Skills, and "Cloud code execution and file creation."